**My summed project rows differ from the overall total by a sliver far out in the decimals. Bug, or normal?**

Normal: a Usage and Cost Analytics API report grouped by project and project tag matches its total apart from rounding in the last few decimal places. Get the total by repeating the request with both group-by values omitted, which returns one row.

```python
from decimal import Decimal
import anthropic

client = anthropic.Anthropic()
month = dict(
    starting_at="2026-11-01T00:00:00Z",
    ending_at="2026-12-01T00:00:00Z",
    limit=1000,
)
cost = client.beta.organization.analytics.cost

grouped = cost.list(
    group_by=["claude_project_id", "tags.claude_project[cost_code]"], **month
)
print(sum(Decimal(row.cost.amount) for row in grouped))
print([row.cost.amount for row in cost.list(**month)])
```

Both figures are in cents. The sum must include `amount` from every page, which the Python SDK requests for you. A gap larger than rounding needs investigating. This grouping is in beta, for Claude Enterprise organizations with access to project tags.